"The logs say it answered right away, but my screen was blank for ages," a beta tester writes about a meal-budgeting app that uses the Claude API with a model that thinks before answering.

Both accounts are true. The logs record time to first token, which counts the first token of any kind, thinking included. The tester felt time to first visible output: how long before the first output a person or the application can use arrives. That output is either the first text or the start of a tool call.

When the model thinks first, visible output comes only once that thinking is done, whatever the display setting. It can therefore be many seconds later than time to first token. The developer should record the moment the first text or tool call starts as a separate number, and shouldn't expect a display setting to move it ahead of the thinking.